"Can you send us two links, one per team?" That was the draft message from a developer at a beverage company to the vendor of its Claude-powered sales forecasting tool. The company runs two Claude organizations, one for marketing and one for supply planning, and the developer assumed each had to file its own paperwork with Anthropic.

One application is the rule. A company that applies from a vendor's link for Enterprise Frontier Safeguards (EFS, in beta) or the data retention exemption does so once for the whole company. With several Claude organizations, it decides which one applies before opening the link, which lasts only about an hour. The applicant needs the Organization Admin role in that organization and in each organization already linked to it in the Verification Portal, Anthropic's site for applying to programs.